A theatre lighting assistant drops one `thinking` block from the end of its history before every Claude API request, including requests made while a dimmer-rack lookup is still pending. A run of the `prefix_diff.py` comparison script reported nothing wrong.

Preserved thinking, the check applied to replayed thinking blocks, does allow removal from the end, but two constraints limit it.

First, thinking blocks with no other block between them in a turn are checked together. The app must leave out all of them or none, so dropping exactly one can split a group. `prefix_diff.py` does not test this, which means a clean run proves nothing about it.

Second, an assistant turn whose `tool_use` still awaits its `tool_result` should keep its thinking. The trimmer should skip the pending lookup turn and treat adjacent thinking blocks as a single unit everywhere else.